A night-shift nurse had been feeling worn down for months and wanted to talk to a therapist, but she needed one her insurance would cover. She already used Claude and wondered whether it could help her look. The Claude marketplace on claude.com lists Rula, a connector that can be added to Claude to find a mental health provider who takes the user's insurance. The listing has an "Add to Claude" button for adding it. Rula is meant for finding ongoing care. The Rula Connector is not for use in emergencies. Anyone experiencing emotional distress or a suicidal crisis should call or text 988, and anyone facing a medical emergency should call 911. For the nurse, whose need was steady support and not a crisis, the connector fit the task.